**How many times a day a widget can ask Claude**

Thirty requests to Claude per day, counted per widget and per device, is the allowance for a home screen widget built with Claude for Android (beta; Pro, Max, and Ultra plans). Those answers draw on the plan's usage limits, as do creating a widget and editing one. When the 30 are used up, the widget says "Daily limit reached."